A home-renovation estimating app serves Claude to contractors through Amazon Bedrock. Its developer is sketching where each contractor's saved conversations end up, and one roofing firm has no storage bucket assigned. She wonders whether her team has to host and read that firm's transcripts.

The answer depends on Enterprise Frontier Safeguards (EFS), which keeps retained prompts and responses in storage that the customer controls. The roofing firm is an end customer, meaning a customer that the platform serves Claude to, and it doesn't use EFS. If requests from an end customer without EFS are retained on Amazon Bedrock, Amazon stores them and Amazon reviews them.

Her sketch therefore names Amazon for the roofing firm. The same entry applies to a contractor that later leaves EFS or loses approval: without EFS, storage and review of its retained requests fall to Amazon.